Getting Claude to follow a design system takes Claude Desktop version 5.11492.0 or later, a different threshold from the 4.16336.0 needed to create designs and decks at all through a third-party provider. On that version, Claude can use a design system a user has added locally on their computer or one an admin has published as a plugin. Anthropic describes this as part of its Design and Slides beta, dated November 19, 2026.